Claude Design moved from a side project to a staffed project after an idea pitch session at an Anthropic Labs team offsite. Every person there threw together slides with it, often in the middle of the meeting before their turn to present. Nate Parrott, the product designer who built the tool, says this was when he first realized how compelling it was, and that the session convinced the Labs team to staff it.